The first-screen decision in connector sign-up with Claude (beta), called "Choose what happens first", has three cases that your authorization server tests in order after saving Claude's request:

1. The person is logged in to your product: skip to the permission screen, or treat them as logged out.
2. The request includes `idp_hint=claude`: send your sign-in request at once, or show your optional Continue with Claude page.
3. Neither applies: show the login page. Its Claude button leads to the sign-in request, and any other login leads to the permission screen.